**Q: One vendor told us their system prompt instructs the coding agent's model to decline harmful requests. That counts as a solid answer on refusals, right?**

No. Anthropic's enterprise guide to securing coding agents (November 23, 2026) lists almost exactly that line, "Our system prompt instructs the model to decline," as the weak answer to the question "Does the model refuse when it should?" The good answer, according to the guide, is refusal trained into the model's weights, with published rates. The question matters because the model is the first check on a harmful request and makes a bad action less likely. It is the first of six questions the guide recommends asking to verify that a coding agent is enterprise ready.